An appliance repair firm wants customers to show a broken dishwasher to an agent over a live camera call. Mei, the firm's mobile developer, already shipped text support in the Android app. She asks herself whether the camera feature needs the same sign-in call that text support used.

According to the lifecycle guide for the Zoom Contact Center Android SDK, part of the partner-built Zoom plugin in Anthropic's knowledge-work-plugins repository, a video channel launches differently from chat. The app first configures preview and auto-join options as needed. Then it calls `fetchUI()`.

For Chat and ZVA channels, the guide has the app call `login()` before `fetchUI()`. For video, it says login is typically internal to the flow, so the listed video steps include no explicit `login()` call. The guide's word is "typically", so Mei should read it as the usual case.